**Q: I created an agent and paused it myself on our self-hosted Claude Managed Agents server. Later our on-call paused it too, using the server API key. I'm not an admin. Can I still unpause it?**

With the built-in roles, no. Three rules combine here. The server API key counts as an administrator, so your on-call's request was an administrator's pause. When an administrator pauses an agent that a non-administrator already paused, the pause becomes the administrator's. And with the built-in roles, only an administrator can lift a pause that an administrator set.

Being the creator let you pause the agent, but the pause is no longer yours. An administrator has to unpause it.